Copying IDs by hand into a config file has become a ritual for a ski-rental chatbot team: after each `terraform apply`, someone looks up the new identifiers so the app can start its Claude Platform agent. One stale value broke bookings for an afternoon.

Terraform outputs replace the copying. Managed Agents sessions aren't resources in the Anthropic Terraform provider (`anthropics/anthropic`), so the configuration should output what the app uses to create one through the SDK.

A session needs two values:

- the agent's `id`
- the `environment_id`

A session can also name these optional values:

- the agent's `version`
- the `vault_ids`
- any memory stores to mount, as `resources`

The team outputs both required values plus `version`, and its app reads them from Terraform. Sessions that should start on a schedule call for a scheduled deployment instead.